Adaptive thinking, the Claude API mode in which `output_config.effort` sets how deeply Claude thinks, can be undone on Claude Opus 4.6 and Claude Sonnet 4.6. The developer puts the thinking budget back, which means `thinking.type` returns to `"enabled"` with a `budget_tokens` value. Two conditions come with the reversal: the budget is restored between turns, and the request that follows misses the prompt cache. Extended thinking remains deprecated on both models even though such requests work.